An IT administrator at a logistics firm has been asked to find two things: a lower rate in return for committing to a level of Claude API usage, and a cap on what one workspace can spend. She searches the engineers' request code and the Claude Cookbook guide "Cost Optimization on the Claude API" for the right setting and finds neither.

No request parameter controls either one. Committed-use discounts and workspace spend limits are examples of commercial pricing that isn't set by a Claude API request parameter, and that guide puts such pricing out of scope. Its checklist deals with levers that developers apply on the API itself: prompt caching, input token management, agent-loop efficiency, output token management, the Batch API, and model selection and effort.

If the firm's steady-state spend is material, the route for commercial pricing is a conversation with its Anthropic account team.